Anthropic receives the material that the agents read while they forecast a trial's outcome, and a web search or connector receives the queries those agents make, provided the user has allowed it. These are the outside recipients of data described in the README of the clinical-trial-forecast skill, part of Anthropic's anthropics/life-sciences repository. The README points readers to a page on how Claude Science, the app that runs the skill, works with their data.